Ben, a hobbyist building a storm tracker, has his function returning loose dictionaries with keys like `event` and `area`. Nothing explains what each key means, and he wants clients to know the shape of the data in advance.

The Python Model Context Protocol (MCP) server tutorial, using the Python MCP SDK 2.4.0 or higher, defines returned data as pydantic `BaseModel` classes, each field carrying a description. Trimmed to two alert fields, the pattern looks like this:

```python
from pydantic import BaseModel, Field

class Alert(BaseModel):
    """One active weather alert."""

    event: str = Field(description="The kind of weather event")
    area: str = Field(description="The area the alert covers")

class Alerts(BaseModel):
    """Active weather alerts for a US state."""

    alerts: list[Alert] = Field(description="Active alerts, empty if there are none")
```

The SDK turns `Alerts` into the tool's output schema, and each `description` explains a field to whoever reads it.